**If I add Claude Code-only features to my plugin, does it break on claude.ai?**

Mostly no, with one exception. Claude Code supports plugin components that the other apps skip, such as language servers, executables in `bin/`, per-user configuration prompts, output styles, and dependencies between plugins. A plugin containing them still installs on claude.ai and in Cowork, where those parts are skipped.

The exception is `bin/`. A top-level `bin/` directory stops claude.ai and Cowork from installing the plugin at all, so its skills and connectors never arrive there either. If people need your plugin on those surfaces, leave that directory out of the plugin's top level.